Priya runs a two-person studio that makes small web tools for local clubs. She does much of her planning in Claude and wonders whether Claude's marketplace has anything aimed at getting an app built and put online.

One entry that matches her search is Catalyst by Zoho. It appears in the Claude marketplace as a plugin, meaning an add-on that can be added to Claude, and its tagline is "Build, deploy and host apps." The three verbs in that line cover the stages she cares about: making the app, releasing it, and keeping it running somewhere.

The listing sits at claude.com/marketplace/plugins/catalyst-by-zoho-connector. To add the plugin, Priya uses the "Add to Claude" link on that page, which opens in a new tab.